An agent that tries to mark a test as passing in `tests.json` without reading its screenshot is refused in Anthropic's archived Long-Horizon Coding Agent Demo: a hook returns a deny response and explains why. ONBOARDING.md describes this as preventing the agent from self-reporting passes. The Edit becomes possible only once Playwright or `backend-verify.cjs` has been run and the resulting artifacts in `screenshots/` have been opened with `Read`, which `track_screenshot_read()` records. The function enforcing this order is `_validate_test_result_modification()`, found in `src/security.py`.